A hotel revenue manager pulled occupancy numbers last week and is about to present them. She can't remember which table she used or when it was last updated, and one week in the trend line looks oddly empty.

The validate-data skill in Anthropic's Data Analyst plugin includes a pre-delivery QA checklist to run through before sharing any analysis with stakeholders. Its data quality part has six checks. Source verification confirms which tables were used and whether they are the right ones. Freshness confirms that the data is current enough and that the "as of" date is noted. Completeness looks for unexpected gaps in time series or missing segments. The remaining three are null handling, deduplication and filter verification.

Her three doubts match the first three checks. Running `/validate-data` on her occupancy analysis has Claude work through the checklist as step two of the workflow.